Prosper Global, a humanitarian organization working in 35+ countries, learned four lessons about bringing field teams onto Claude in new contexts, according to Nayid Orozco. Field teams need persistent context, so they are not rebuilding background every session. They also need version-aware accuracy on technical systems, a low-bandwidth option for remote districts, and short practical training rather than long sessions.